**What does the Notion connector for Claude actually do?**

The Notion connector, listed in the Claude marketplace, links a Notion workspace to Claude. Its listing sums up the purpose as connecting the workspace "to search, update, and power workflows across tools." The idea, according to the listing, is that an agent works from the same context as the team and as other agents. In practice it names three activities: searching the workspace, creating and updating pages, and saving work back to Notion. The connection therefore runs in both directions, since the agent can read what is already stored in Notion and can also write its results there.